Long grant proposals are the main output of a nonprofit's writing assistant, built in Python on the Anthropic SDK's beta tool runner with `stream=True`. Claude passes each full proposal as an argument to a saving function. Staff want to watch that proposal being written instead of waiting for the finished argument.

Eager input streaming covers this need: a tool's input streams as it is generated. For tools given to `client.beta.messages.tool_runner(...)`, the setting goes on the decorator:

```python
@beta_tool(eager_input_streaming=True)
def save_proposal(title: str, body: str) -> str:
    """Save a grant proposal."""
    ...
```

There is a cost. With eager streaming the server no longer validates the tool input. The runner never calls `save_proposal` on input it cannot parse, but a `ValueError` then surfaces while the per-turn stream is being iterated, so the `for ... in runner` loop needs a `try`/`except ValueError` around it.